Seven days is the safety reporting window for fatal or life-threatening events in a drug trial, and 15 days applies to unexpected related serious adverse events. Alongside those deadlines come an IND submission that FDA reviews for 30 days (the trial may go ahead absent a hold), institutional review board approval, informed consent under 21 CFR 50, and yearly reports on safety, progress, amendments and IB (investigator's brochure) updates. Anthropic's clinical-trial-protocol skill (anthropics/healthcare) gives this 21 CFR 312 list for Phase 2 or 3 studies in Section 10.6.